**What Claude.ai users did least often**

Checking facts and claims that matter was the rarest fluency behavior that Anthropic observed on Claude.ai, present in 8.7% of sampled conversations. Consulting the AI on approach before execution came next at 10.1%. Users questioned reasoning that didn't hold up in 15.8% of conversations, defined the audience for the output in 17.6%, and identified when the AI might be missing context in 20.3%. These five make up the lower end of the 11 behaviors ranked in Anthropic's February 2026 AI Fluency Index.